To keep any one employee from running up a large bill, a developer at a solar installation company planned a job that pulls Claude costs each night and messages whoever seems to be overspending. What management actually asked for is a ceiling on each person's spend.

Claude Platform has a separate tool for that goal: the Spend Limits API sets a spend limit on each member.

The job was going to use Usage and Cost Analytics API reports by project and project tag, which answer a different question. Those reports, in beta (header `analytics-usage-cost-2026-08-24`) and only for Claude Enterprise organizations, break down usage and cost by claude.ai project or by a label on the project, such as `cost_code`. They suit charging work back to a code or finding the most expensive projects. For per-member limits, the developer should use the Spend Limits API.